**When I pick a supplier without explaining why, the claude-for-manufacturing skill fills in a sensible justification for me, doesn't it?**

No. The selection record that the `supplier-quote-request` skill writes has a field for the explanation, `buyer_reason`, but it holds only the buyer's own words, verbatim. The plugin's supplier-bid contract says of this field, "Never written for them." The field is optional and typed as string or null, so a buyer who offers no reason can leave it null. Where the buyer does give one, it is stored as said. The contract's sample record shows it this way:

```yaml
buyer_reason: "Approved source, no tooling, fits the Example Hydraulics date."
```